Some Claude Code Analytics API records name a person by email, such as developer@example.com, and others name an API key instead. A report that labels each row with whoever performed the Claude Code actions has to read `email_address` in the first case and `api_key_name` in the second. The first kind is a `user_actor` and the second an `api_actor`. Both appear under the `actor` dimension in responses from this Admin API.